An invitation to a Claude Team or Enterprise plan can be sent to someone who already uses Claude personally with their work email. After joining, the person has two accounts: the personal account and the Team or Enterprise plan account. Toggling between them happens through the menu that opens when they click their initials or name in the lower left corner of Claude.